A pull request begins trimming old tool results to save space. On Sonnet 5.5+, Claude Mythos 5.1 and the other Claude API models with preserved thinking, that rewrite of earlier turns invalidates the thinking blocks after it. The regression should break the build before it reaches users. To arrange that, have the CI pipeline replay a recorded multi-turn conversation for every traffic class under the setting that rejects mismatched requests, which is `"error"` for `prefix_mismatch_behavior`.